Suppose some workers in self-hosted Claude Managed Agents can reach a system that only certain callers are allowed to use, or some agents run untrusted code while others run trusted code. Each case involves different trust levels, and each level belongs in a dedicated deployment that shares no database, server API key or workers with the others. A deployment per tenant, built the same way, is also how two tenants are kept apart.